A startup founder checks how much of her allowance is left several times a day in Claude Code, but the used and unused halves of the bar look nearly the same on her monitor. She also wants to tell at a glance who said what in a conversation.

Four tokens in a Claude Code custom theme address this. For the usage meter in the `/usage` view, `rate_limit_fill` colors the filled portion and `rate_limit_empty` colors the unfilled portion. For speaker labels, `briefLabelYou` colors the `You` label on her messages and `briefLabelClaude` colors the `Claude` label on assistant messages. She writes them into the `overrides` object of a JSON file in `~/.claude/themes/`:

```json
{
  "name": "Meter",
  "base": "light",
  "overrides": {
    "rate_limit_fill": "#1d4ed8",
    "rate_limit_empty": "#e2e8f0",
    "briefLabelYou": "#047857",
    "briefLabelClaude": "#c2410c"
  }
}
```

Choosing Meter in `/theme` applies all four.